Experimental features and new model capabilities reach Claude Platform developers ahead of the standard API through beta headers. A developer whose long Claude Sonnet 5.5 responses stop in the middle of a tool call can opt in to the beta that continues them by sending this header with the Messages API request:

```http
anthropic-beta: resumption-2026-10-08
```

The value names the Resumable Messages beta, which is offered on select models and requires the header. The request that enables the feature also sets `resumption` to type `enabled`.